The `program` column of the `enrollment` table, in the canonical schema of Anthropic's healthcare fraud-detection skill (anthropics/healthcare), holds the payer's line of business. Its value is constant per payer feed. For a Medicaid MCO (managed care organization) the value is `medicaid`, and for an MA (Medicare Advantage) plan the value is `medicare`. The `enrollment` table itself is the coverage timeline, with one row per contiguous coverage span.